# The Claude Opus line from Opus 3 to Opus 4.5: a lifecycle history

Each Opus deprecation followed two steps. Anthropic first marked the model deprecated, meaning usable but no longer recommended, and assigned a retirement date. Once a model is retired, requests to it fail.

Claude Opus 3 (`claude-3-opus-20240229`) was deprecated on June 30, 2025 and retired on January 5, 2026. It outlasted models that received notice after it: `claude-3-5-sonnet-20240620` and `claude-3-5-sonnet-20241022`, the two Claude Sonnet 3.5 versions, were deprecated on August 13, 2025 and gone by October 28, 2025.

Claude Opus 4 (`claude-opus-4-20250514`) shared its April 14, 2026 notice with Claude Sonnet 4 (`claude-sonnet-4-20250514`), and the pair left the Claude API on June 15, 2026. Claude Opus 4.1 (`claude-opus-4-1-20250805`) was handled separately, with notice on June 5, 2026 and retirement on August 5, 2026.

All three of these Opus models have one recommended successor, `claude-opus-4-8`. It also replaces `claude-2.0` and `claude-2.1`, retired July 21, 2025, bringing its total to five models.

Claude Opus 4.5 (`claude-opus-4-5-20251101`) broke that pattern. The November 23, 2026 notice directed developers to Claude Opus 5.6 (`claude-opus-5-6`), and offered Claude Opus 5.5 (`claude-opus-5-5`) to organizations that can't satisfy Claude Opus 5.6's data retention requirement. Retirement was set for January 22, 2027 on the Claude API, Claude Platform on AWS and Claude Models on Google Cloud (Anthropic managed). Microsoft Foundry had a conditional exception to February 22, 2027, for Azure subscriptions that called the model before January 22, 2027. Amazon Bedrock and Claude Models on Google Cloud (Google managed) are partner-operated and pick their own dates.